The 3-statement-model skill in Anthropic's anthropics/financial-services repository labels its "Formulas over hardcodes" rule non-negotiable. Every projection cell, roll-forward, linkage and subtotal must be an Excel formula. A hardcode, meaning a pre-computed value written into a cell, is ruled out for those cells:

```python
ws["D15"] = 12500
```

The only cells that may hold hardcoded numbers are historical actuals and assumption drivers in the Assumptions tab.